**How to connect an MCP server partway through a Claude Messages API conversation (beta, Python)**

The MCP connector lets Claude use tools hosted on a remote MCP server. If the need for a server appears after the conversation has begun, you can make its tools available without editing the `tools` array.

1. Send two beta headers: `inline-tools-2026-09-15`, and one of `mcp-client-2026-09-15` or `mcp-client-2026-11-21`. Never send both `mcp-client` versions, and confirm that your platform accepts the one you pick.
2. Put the server's URL, name and token in `mcp_servers`, as in any MCP connector request.
3. Leave an ordinary tool, here `get_weather`, in `tools`.
4. After the user turn, append a `role: "system"` message holding a `tool_addition` block whose `definition` is an `mcp_toolset`.

```python
client = anthropic.Anthropic()

response = client.beta.messages.create(
    model="claude-opus-5-6",
    max_tokens=1024,
    betas=["inline-tools-2026-09-15", "mcp-client-2026-09-15"],
    mcp_servers=[{
        "type": "url",
        "url": "https://mcp.example.com/calendar",
        "name": "calendar",
        "authorization_token": "YOUR_TOKEN",
    }],
    tools=[{
        "name": "get_weather",
        "description": "Get the current weather for a location.",
        "input_schema": {
            "type": "object",
            "properties": {
                "location": {"type": "string", "description": "City name"},
            },
            "required": ["location"],
        },
    }],
    messages=[
        {"role": "user", "content": "What is on my calendar tomorrow?"},
        {
            "role": "system",
            "content": [{
                "type": "tool_addition",
                "tool": {
                    "type": "tool_definition",
                    "definition": {
                        "type": "mcp_toolset",
                        "mcp_server_name": "calendar",
                    },
                },
            }],
        },
    ],
)
```

The calendar tools are offered from the position of that system message onward. Notice how little the block says about the server: `mcp_server_name` matches the `name` in `mcp_servers`, and that is the only link. URLs and tokens never go inside a `tool_addition` block.